Before any other Kubernetes change, `server.resources.limits.memory` in the old server values file must match the memory limit that your self-hosted Claude Managed Agents server runs with now. That limit is `6Gi` unless you changed it. The edit matters when redeploying the old release because the old chart's limit is 4 GiB, and under it a session with a thread larger than 512 MiB ends permanently.